About a minute is the setup time that Ontra's Claude marketplace listing gives for connecting an AI tool to Ontra data. The user completes an OAuth flow with their Ontra credentials, and can then query Ontra data directly from Claude or another AI tool instead of switching applications. The product being set up in that step is the Ontra MCP Server, listed in the marketplace as the Ontra plugin.